After editing the travel demo, a QA engineer is tired of pasting the same test conversations into two browser tabs. He wants them run from the command line.

Anthropic's anthropics/commerce-agents repository has a script for the sample conversations listed in the ACME Travel README:

```bash
scripts/smoke_chat.py --vertical travel
scripts/smoke_chat.py --vertical travel --merchant
```

The first form runs three storefront turns: planning a long weekend in Lisbon day by day, comparing the chosen stay with a refundable alternative, and adding the refundable stay while asking about the cancellation window. The second runs five portal turns, which begin with two softly pacing stays and a staged midweek rate cut of about ten percent. The third portal turn applies nothing until the change is approved on its card. The last two turns, a shoulder-season campaign draft and a review of listing pages, follow that approval.